**Q: I've shipped plenty of integrations, and I'm guessing the Claude Marketplace needs some closed, proprietary format for its plugins. Correct?**

No. Builders who want to reach teams that use Claude through the Claude Marketplace create a connector or plugin using the Model Context Protocol (MCP) and Agent Skills. In its September 23, 2026 announcement, Anthropic described these two as "the open standards pioneered by Anthropic." Creating a connector or plugin is one of three listing paths, and it is the one meant for companies building for teams that use Claude. The other two are applying to list a Claude-powered agent or product, and joining the Claude Partner Network as a consulting or systems integration firm.